`Remove-Item -Recurse -Force` clears npm's `ENOTEMPTY` error for Claude Code in Windows PowerShell. One command deletes both the old package directory and any leftover `.claude-code-*` directories:

```powershell
Remove-Item -Recurse -Force "$(npm root -g)/@anthropic-ai/claude-code", "$(npm root -g)/@anthropic-ai/.claude-code-*"
```

`npm root -g` finds the global package directory. If the directory named on the error's `npm error path` line is not under it, delete the directories the error names instead. Reinstall Claude Code afterwards.